An event planner has site visits all morning and needs a run-of-show document ready by lunch. Her usual habit is to sit in a conversation with Claude, answer follow-ups, then paste the reply into a blank file and format it. Today she cannot stay at the keyboard.

The difference between the two modes is her role and what she gets at the end. In Claude Chat, she is present for every turn, and the output is text that she reads, copies or takes elsewhere. In Claude Cowork, she describes the job once and checks back, and the output is a finished file or an action taken. She should choose Cowork, explain what the run-of-show must include, and look in between visits. Claude still asks for her approval before anything consequential, such as sending the document by email.